Picture an application on Claude Managed Agents (beta) that calls a memory store endpoint and then attaches that store to a session, a run of an agent with its own container. Both steps involve memory, yet they need different beta headers because they hit different endpoints. The attach step is handled as a session call and uses `managed-agents-2026-04-01`. The direct memory store request uses `agent-memory-2026-07-22`, and it fails with a 400 if the general header is sent along with it.